`event.id`, the top-level ID of a Claude Managed Agents webhook event, identifies the event and not an individual delivery. Every retry carries it unchanged, which makes it the key for deduplication. A handler that has already seen the ID acknowledges the request, for example with 204, and skips processing. In Python with Flask, where `event` is returned by `client.beta.webhooks.unwrap()` and `seen_event_ids` is your own set of IDs:

```python
if event.id in seen_event_ids:
    return "", 204
seen_event_ids.add(event.id)
```